**How can I see or stop what's running in the background?**

*Claude started some things in the background of my Claude Desktop Code session, a shell command and a couple of subagents, I think. Where do I see them, and can I kill one?*

Open the **Background tasks** pane, which you can do once the session has background work. It lists what's running inside the current session: subagents, background shell commands, and dynamic workflows. Click an entry to view its output in the subagent pane or to stop it.

The pane covers the current session only. To find out what your other sessions are doing, use the sidebar or ask Claude to check on them.